A library's reading-recommendation service has a C# desktop client and a Java server, and both declare variables for the body of a chat message. After the SDK upgrades, neither compiler recognizes the type.

The content class was renamed in the Claude SDKs for API version `2026-10-21`:

| SDK | Old name | New name |
| --- | --- | --- |
| C# v13 | `MessageParamContent` | `MessageContentParam` |
| C# v13, beta | `BetaMessageParamContent` | `BetaMessageContentParam` |
| Java v3 | `MessageParam.Content` (nested) | `MessageContentParam` (top-level) |

Java's beta class has the same name with a `Beta` prefix.

The Java server has method names to update too. On the content class, the `BlockParams` part of a name (`BetaContentBlockParams` in beta) becomes `ContentBlockParams`. This affects `ofBlockParams`, `blockParams()`, `isBlockParams()`, `asBlockParams()`, and the visitor's `visitBlockParams`. For example, `isBlockParams()` turns into `isContentBlockParams()`.